Limiting what an attacker can reach from a foothold calls for treating a request from one internal service to another like traffic arriving from the internet, with authentication and authorization each time. Adoption can proceed in stages, and both the NCSC's zero trust principles and CISA's Zero Trust Maturity Model lay out such paths. The practice is known as zero trust architecture, and Anthropic recommends it in the guidance "Preparing your security program for AI-accelerated offense."